**Q: Should I model the Models API's `line` field as a strict enum in my types? And can it ever be empty?**

A closed enum is a bad fit, and yes, the value can be `null`. In the Claude Models API response, each model has a `line` field naming the model line it belongs to. Claude Opus 4.5 and Claude Opus 4.6, for instance, both report `opus`. A model that belongs to no line reports `null`.

Anthropic might add more lines, so the set of values isn't fixed, and your code should tolerate one it hasn't seen. Use `line` for grouping models, as in a model picker with one heading per line plus a bucket for `null`. Read the field directly rather than inferring the line from the model's `id`.